`ANTHROPIC_API_KEY` is one of three variables that Docker Compose passes from your terminal to a self-hosted Claude Managed Agents server. The other two are `ANTHROPIC_BASE_URL` and `ANTHROPIC_AUTH_TOKEN`. If any of them is set, the server uses that value for its model calls. Remove all three before you run Compose commands, such as during a rollback:

```bash
unset ANTHROPIC_BASE_URL ANTHROPIC_API_KEY ANTHROPIC_AUTH_TOKEN
```